Verification by Anthropic, not capability or price, is what separates two otherwise matching Claude models. One of them is Claude Fable 5.2. The other shares its capabilities, specifications, and pricing, but is offered only to organizations that a verification program such as the Cyber Verification Program has verified. To request that second model, an organization either contacts its account team or submits an application to whichever program fits its use case. The gated model is named Claude Mythos 5.2.